**`inline_pastes` on `SDKUserMessage` (TypeScript Agent SDK)**

`inline_pastes` is a string array on the user input type `SDKUserMessage` that requires TypeScript Agent SDK v0.3.280 or later. Each string names one part of `message.content` that the user pasted. Claude Code may wrap a listed paste in `<pasted_content>` tags at the position where it already stands, so Claude can separate pasted material from the user's own words. Claude Code reads the first 100 non-blank entries and ignores the rest. If `message.content` has several text blocks, a paste is wrapped only when it sits in the last text block or fills a whole block.

```typescript
const message: SDKUserMessage = {
  type: "user",
  message: { role: "user", content: "Why does npm ERR! code E404 appear here?" },
  inline_pastes: ["npm ERR! code E404"],
  parent_tool_use_id: null,
};
```